Creation time is the only chance to set certain session metadata on a self-hosted Claude Managed Agents server. A later update gets a `400` error whether it removes such a key, changes it, or adds it. The keys affected are the ones that the server forwards to obtain short-lived gateway tokens, so the restriction on forwarded session metadata applies only when your server forwards keys for that purpose.